A front-end designer at a webinar agency wants a graph that moves while a presenter's Zoom connection is being tested. Waiting for the final report would leave the screen blank during the test, so he needs a place where data shows up as it comes in.

In the Zoom Probe SDK (`@zoom/probesdk`), that place is the stats callback, the function passed as the fourth argument to `prober.startToDiagnose`. It receives `stats` objects during the run. The notes to the Comprehensive Network Diagnostic Pattern, an example in the Zoom plugin in Anthropic's knowledge-work-plugins repository, recommend it for this purpose and add a caution: "Use stats callback for realtime charting; keep callback lightweight."

The example's own callback is a single statement that stores each object in an array:

```javascript
(stats) => {
  statsHistory.push(stats);
}
```

The designer can feed his chart from this callback while keeping the work inside it small.